**Where your input goes in a Claude Code teammate's view**

Input typed while you look at an in-process teammate's session is routed by type. In Claude Code agent teams (experimental; set `CLAUDE_CODE_EXPERIMENTAL_AGENT_TEAMS=1`), the teammate receives your plain text and skills, while the lead, the main session, receives built-in commands. A confirmation prompt appears for the commands that would affect the lead's conversation rather than the teammate's: `/compact`, `/clear`, and `/rewind`. Commands that would change the lead's model or fast mode are blocked here, which is why `/model` and `/fast` can't be run until you leave the teammate's view.